**Orchestration example quits after one turn and allows just two subtasks. What did I break?**

Check your environment for `DOC_TEST_MODE`. Anthropic's Python orchestration mode example for the Claude API reads that variable and shrinks its limits when it is set:

```python
DOC_TEST_MODE = bool(os.environ.get("DOC_TEST_MODE"))
MAX_TOTAL_SUBTASKS = 2 if DOC_TEST_MODE else 200
MAX_SUBAGENT_TURNS = 1 if DOC_TEST_MODE else 15
MAX_MAIN_TURNS = 1 if DOC_TEST_MODE else 30
```

With the variable set, both the main loop and the subagent loop stop after a single turn, and subtasks are capped at 2. The check exists so that an automated docs harness can confirm that the file compiles and finishes quickly without running the full orchestration. For a real run, leave it unset.